**Losing track of what is running in the background**

Lucia is the only engineer at a small e-commerce startup, and she often has several Claude Code sessions working in the background: one on a checkout bug, one on image resizing, one on a dependency upgrade. She keeps a sticky note on her monitor listing them, and the note is usually out of date by lunch.

Claude Code has a command for this overview. From her shell, Lucia runs:

```bash
claude agents
```

It gives her one screen for her background Claude Code sessions, which replaces the sticky note. The `claude agents` command is still a research preview. Since her sessions handle separate pieces of work at once, each should also have its own checkout, such as a worktree, so that their edits can't collide.